**Worked example: a meeting panel that also lists recordings**

Suppose a developer is building a Zoom App, a web app that runs in the Zoom client's embedded browser. It is hosted at `yourdomain.com`, shows who is in the current meeting, and lists recordings. The design below applies the Zoom Apps architecture guide from the Zoom plugin's zoom-apps-sdk skill in the anthropics/knowledge-work-plugins repository.

Meeting and participant details come from the contextual layer, meaning the APIs of the Zoom Apps SDK. These APIs supply meeting, user and participant information, and a call to `config()` is the only authentication that they require. The guide sketches the frontend like this, with the configuration options elided:

```
import zoomSdk from '@zoom/appssdk'
zoomSdk.config({...})
zoomSdk.getMeetingContext()
```

Recordings belong to the server-side layer. The app's backend calls the Zoom REST API, which opens the full Zoom API of users, meetings and recordings, and for that it needs OAuth tokens.

On first launch the developer sees an empty panel and no error message. That matches what happens when the domain allowlist has not been configured, because the Zoom client will load a URL only if its domain is on that list. The developer adds `yourdomain.com`, then the CDN domain that serves the app's fonts, since CDN domains for fonts, CSS or images are required entries. Two more items get checked: `appssdk.zoom.us` is needed if the CDN is used, and any API domain that the frontend calls directly has to be listed too.